# Decision guide: what `fto-triage` recommends after a first look

The `fto-triage` skill, part of the ip-legal plugin in Anthropic's claude-for-legal repository, gives Claude instructions for a first look at patents that might block a product. Freedom to operate (FTO) is the question of whether such patents stand in the way. The skill sorts its recommended next steps by what the triage found.

**Does every element of an independent claim map to the product on a literal read?** The instruction is "Stop and get patent counsel." The typical options are a formal FTO opinion, a design-around, a license, a validity challenge through inter partes review or post-grant review (IPR/PGR) or, rarely, proceeding at risk. The skill treats the choice among them as a business decision informed by counsel.

**Do the elements cut both ways, or does claim construction (how a claim's terms are interpreted) decide the result?** Registered patent counsel should run a full FTO study. The skill adds: "Do not launch on this triage."

**Does the patent look expired, abandoned or unenforceable?** An attorney confirms whether it is in force. The triage does not make that confirmation.

**Did no patents turn up while no patent database was accessible?** A formal search comes next, not a launch decision.

**In every case**, Claude is told to flag a willfulness risk. Once the triage surfaces a specific patent, the company knows about it. According to the skill, going ahead without further counsel review can support a willfulness finding and enhanced damages under § 284, and patent counsel should document the path forward.